The repair to a hotel group's guest-messaging agent will take Chiara most of the afternoon, and she doesn't want the agent answering anyone in the meantime. She considers asking the web team to hide the chat window.

Claude Managed Agents has a direct control for an agent that risk detection flagged. On the page with the agent's findings, **Pause agent** stops the agent before the fix is applied. After she confirms, all of the agent's running sessions stop and new sessions are blocked.

The pause has a cost that Chiara should weigh before clicking. It ends the sandboxes of all the agent's sessions, not only the flagged one, and resuming the agent doesn't bring those sandboxes back. If she accepts that, she pauses, applies the fix, updates the existing sessions, and then resumes the agent.